**Code review: a shell script that prints RBAC Group names and roles**

A teammate submitted this script for a Claude Enterprise organization, the only kind of organization that can use the RBAC Groups API. It calls the List RBAC Groups endpoint of the Claude API and uses `jq` to print each group's name and role IDs.

```bash
curl https://api.anthropic.com/v1/organizations/rbac_groups \
    -H 'anthropic-version: 2026-10-21' \
    -H "Authorization: Bearer $ANTHROPIC_API_KEY" \
  | jq '.data[] | {name, role_ids}'
```

**Authentication: approved.** The API key comes from `$ANTHROPIC_API_KEY` and travels in the `Authorization` header as a Bearer token. The double quotes around that header let the shell expand the variable.

**Version header: approved.** `anthropic-version` is an optional string header on this endpoint. The value here, `2026-10-21`, matches the one in Anthropic's example call.

**Field names: approved.** In the endpoint's example 200 response, a group in `data` carries `id`, `created_at`, `name`, `role_ids`, `source_type`, `type` and `updated_at`, so `name` and `role_ids` are spelled correctly. Run against that example, the filter would print the name "Engineering" and one role ID, `rbac_role_016J8xVtKpDq3Wy9ZmN2hR4s`.

**Suggestion: print the group ID too.** Adding `id` to the filter makes each line easier to match later. In the example, the Engineering group's `id` is `rbac_group_012rppKaSVsmTo6NqRDXQXNF`; note that its prefix, `rbac_group_`, differs from the `rbac_role_` prefix in `role_ids`. The same group has `type` equal to `"rbac_group"` and `source_type` equal to `"direct"`, should the report need those columns.

**Change requested: paging.** The script makes one request and ignores `has_more`, so it prints only the first page.